`globalThis.fetch` is the global function that the Anthropic TypeScript SDK requires by default. Assigning a different implementation to it, known as polyfilling the global, makes the SDK use that implementation. The alternative leaves the global alone and passes the function to the client as `new Anthropic({ fetch })`. Here `my-fetch` represents whichever module supplies your function.

```typescript
import fetch from "my-fetch";

globalThis.fetch = fetch;
```